**Learning what happened to a request in a Claude API batch**

For a request sent as part of a Message Batch in the Claude API, there are three situations to tell apart. Successful processing yields a Message output, failed processing yields an error response, and a request that was never attempted comes with the reason, cancellation and expiration being examples. Whichever of these applies is carried in the request's processing result, whose type is `MessageBatchResult`.